**Can every Team or Enterprise organization use the new Projects in Claude Code, or are some blocked?**

Some are blocked. Projects, the public beta feature where Claude coordinates your work in one conversation and starts a thread for each task, aren't available to certain organizations. These include organizations with HIPAA enabled, Zero Data Retention, customer-managed encryption keys (CMEK), or some custom data retention settings.

Only some custom retention settings rule Projects out. If yours is one of them, you find out when you turn on the **Project coordinator** setting at **Organization settings > Projects**, where you see this message: "Projects isn't available for organizations with a custom data retention period". Other organizations may be excluded too, since this list isn't exhaustive.